Spend caps on Claude Enterprise set ceilings on consumption. They do not decide how quickly a group approaches its ceiling. Four other levers do that: the model default together with the effort level, organization instructions that reach members inside the conversation, customizations such as skills and Projects that allow reuse, and the habits members follow when they run agentic tasks, where Claude takes many steps on its own.